Olga has inherited an unfamiliar codebase at a publishing company. She must add a feature to code she has never read, then update the same pattern in three separate files.

Anthropic's Claude Code subagents guide describes a pattern for each step, both using subagents, which are isolated Claude instances with their own context windows. In "research before implementing," a subagent studies the unfamiliar code first, and a synthesized summary arrives instead of twenty files of raw context. The implementation discussion then starts informed rather than exploratory. In "parallel modifications," each subagent takes one file. According to the guide, three subagents working in parallel finish in roughly the time one would take, and each focuses on its file without context from the others causing confusion or inconsistency.